**Q: It's plain JavaScript, so why does `Date.now()` blow up in my Claude Code workflow script? I only want to stamp a report.**

Claude Code does this on purpose. Inside a dynamic workflow script, `Date.now()`, `Math.random()`, and `new Date()` called with no arguments all throw. The reason is that a relaunched run needs to repeat the same `agent()` calls, the calls that spawn subagents, and a current time or random number could change them between launches.

Supply the timestamp from outside instead. A saved workflow accepts input through the `args` parameter when you invoke it, and the script reads that input from a global named `args`. Pass your timestamp that way and use it in the report. If you omit the input, `args` is `undefined`.